**Q: Our only Primary Owner in Claude for Government retired and can't sign in anymore. Are we locked out of administration, and how do we get a new one?**

You are not locked out. Until a new Primary Owner is in place, your Owners and tenant administrators can keep managing users and settings. Your Owners can't fix the gap themselves, though, because an Owner cannot grant the Primary Owner role.

The path depends on billing. If your Claude for Government organization does not manage its own billing account, ask a tenant administrator (a tenant-level membership managed on the **Admins** page) to promote a replacement. If your organization does manage its own billing account, contact Anthropic instead to have a new Primary Owner appointed.